**Pictures arrive as links in the Wolfram Alpha tool result**

Flags, locations and page hits history are visual content, yet the tool result that Claude received in the April 3, 2024 Claude Cookbook recipe for the Wolfram Alpha LLM API was text only. Where a picture belonged, the API wrote a web address instead of the picture's data. The locations section of the population example consisted of this:

```text
Locations:
image: https://www6b3.wolframalpha.com/Calculate/MSP/MSP2445241bhh00e1he97fd00002684a23aaahea47d?MSPStoreType=image/png&s=14
```

The marker for these entries is the prefix `image:`, followed by the URL.